A greeting-card shop writes verses through the Claude API. Its developer found several ways to shorten the wait, and the biggest gain raises the bill. She plans to tell the owner only how many seconds were saved.

The `/claude-api latency-optimize` workflow in the `claude-api` skill reports three things together for every result: seconds, quality and cost. Quality comes from the project's eval, meaning its own test of whether answers stayed good.

One more figure is required here. Because the headline result depends on paying more, the report places beside it what the changes that add no cost achieve on their own. The owner then reads two outcomes side by side, the paid route and the route with no extra spend, each with its wait, its eval result and its dollars.